A fitness studio's developer is building a dashboard where a trainer picks one student's camera to watch during a Zoom class. The list should show only the people whose cameras are on right now.

The RTMS lifecycle guide from the Zoom plugin in anthropics/knowledge-work-plugins handles this for RTMS's new single-individual-video mode. RTMS streams Zoom media, and in this mode its signaling WebSocket reports camera availability as events. An `event_type` of 8 is PARTICIPANT_VIDEO_ON and 9 is PARTICIPANT_VIDEO_OFF, each with a `participants` list of `user_id` values. The guide keeps a Set of active IDs and treats these events as the control-plane signal for which streams can currently be subscribed to.

```javascript
const activeVideoUsers = new Set();

function handleEventUpdate(msg) {
  const eventType = msg.event?.event_type;
  const participants = msg.event?.participants || [];

  if (eventType === 8) { // PARTICIPANT_VIDEO_ON
    for (const participant of participants) activeVideoUsers.add(participant.user_id);
  }
  if (eventType === 9) { // PARTICIPANT_VIDEO_OFF
    for (const participant of participants) activeVideoUsers.delete(participant.user_id);
  }
}
```